A team behind a warehouse inventory auditing tool wants to cut its Claude bill by having one strong model hand out chores to cheaper ones. On Claude Platform this design is the orchestrator strategy: a frontier model runs the loop, plans, dispatches bulk work to lower-cost worker models, and synthesizes their results.

The team should first check whether its jobs have a shape where this pays. In Anthropic's measurements, delegation came out ahead in only two situations. One was routine work with a long cost tail, measured on an easy slice of the BrowseComp benchmark with earlier models. The other was work larger than one context window, measured on an internal defect-search benchmark. If the audits match either shape, the team can trial an orchestrator through multiagent orchestration in Claude Managed Agents. It should adopt the pairing only if it beats a single model's whole curve of score against spend.